**Q: Matter workspaces on. Where does the SaaS review save its output, and can it look at other matters?**

With matter workspaces enabled in the commercial-legal plugin from anthropics/claude-for-legal, the saas-msa-review skill directs Claude to load the active matter's `matter.md`, which supplies matter-specific context and overrides. Outputs are written to that matter's own folder:

```
~/.claude/plugins/config/claude-for-legal/commercial-legal/matters/<matter-slug>/
```

As for other matters, the instruction is strict: Claude must never read another matter's files unless the `Cross-matter context` setting is `on`. All of this is conditional on workspaces being enabled; for in-house users the default is `✗`, and then the skill relies on practice-level context instead.